**I've always treated expiry and deletion as the same thing. For Claude's Files API, is waiting for `expires_at` equal to deleting?**

They differ. Expiration is a lifecycle feature and doesn't guarantee deletion. Once `expires_at` passes, the API no longer serves the content and the file stops counting toward your storage quota. However, the underlying content may be kept for a limited period for safety review before permanent deletion, and the metadata remains visible for up to 30 days. Calling `DELETE /v1/files/{file_id}` deletes a file before its scheduled expiration. Run against an already expired file, the same call removes the metadata immediately. With the Python SDK:

```python
client.files.delete(file_id)
```